**Q: Okay, I'm staring at three timestamps on every agent from `anthropic_beta_bedrock_agents` and I'm not sure which is which. One of them never seems to move even after we edit the agent. What does each one mean?**

The one that stays put is `created_at`. In items returned by the `anthropic_beta_bedrock_agents` data source of the Anthropic Terraform provider (public beta), `created_at` records when version 1 of the agent was created, and it is the same on every version.

`updated_at` is tied to the version the item shows: it tells you when that version was written. `archived_at` records when the agent was archived, and it is null if the agent is not archived. All three are read-only strings.